**Having teachers sign in with district credentials and get accounts automatically**

A district that wants staff to reach Claude through its own identity provider, with accounts created automatically, can arrange both in its Claude for Teachers organization. The admin connects the identity provider and turns on Require SSO to make district single sign-on mandatory. Member accounts can then be provisioned through SCIM. Both controls are found in Organization settings for US K-12 school and district organizations. Admins should expect to lose email invitations, which stop being available after automatic account creation is turned on.